A university library upgrades the self-hosted Claude Managed Agents deployment behind its cataloguing helper, and the new server won't start. The database connection string hasn't been touched in a long time. It turns on TLS through an `ssl` parameter and sets `channel_binding=require`, although the login uses a token.

Both details break rules that apply whichever release the upgrade starts from, and the server starts only when every connection string follows them:

* TLS is configured with `sslmode`, in place of `ssl`.
* `channel_binding=require` has to be removed when the login uses a token or anything else that isn't a SCRAM password.
* The host is named in the string, in its PostgreSQL service file, or in `PGHOST`.
* There is either one port in total or one port for each host.
* The username contains no `:`.

The librarian's developer swaps in `sslmode`, deletes the channel binding setting, and checks the remaining strings.